**Q: Quick check: in the videosdk-windows-dotnet-quickstart layout, the Zoom runtime DLLs go in sdk/x64/lib, correct?**

Not quite. In the `videosdk-windows-dotnet-quickstart` project layout shown in the Zoom plugin's SDK wrappers guide (part of Anthropic's knowledge-work-plugins repository), the runtime DLLs (`.dll`) live in `sdk/x64/bin/`. The `sdk/x64/lib/` folder is for static libraries (`.lib`), and `sdk/x64/h/` holds the C++ headers. All three folders sit under `sdk/x64/`, which is where that layout keeps the Zoom SDK files, apart from the C++/CLI wrapper project and the C# WinForms and WPF apps in the same solution.